**`failIfUnavailable` in Claude Code's `sandbox` settings**

`failIfUnavailable` is a key inside the `sandbox` object, which configures command sandboxing in Claude Code. Set to `true`, it stops Claude Code from starting when the sandbox fails its startup check. The exception is an Anthropic-hosted environment, where the key doesn't block startup. An organization's `managed-settings.json` can carry it next to `enabled`:

```json
{
  "sandbox": {
    "enabled": true,
    "failIfUnavailable": true
  }
}
```